**Q: I've written plenty of routing code, so I was about to split the URI string myself to pull out the document ID in my MCP resource handler. Is that needed in Python?**

You can skip it. For a templated resource, which is a Model Context Protocol (MCP) resource whose URI contains parameters, the MCP Python SDK parses the parameters out of the URI automatically. It then passes them to your function as keyword arguments.

The parameter names in the URI template become the function's arguments. With `{doc_id}` in the template, your function takes an argument called `doc_id`:

```python
@mcp.resource(
    "docs://documents/{doc_id}",
    mime_type="text/plain"
)
def fetch_doc(doc_id: str) -> str:
    if doc_id not in docs:
        raise ValueError(f"Doc with id {doc_id} not found")
    return docs[doc_id]
```

By the time `fetch_doc` runs, `doc_id` already holds the value from the requested URI, ready to look up in the server's `docs` collection.